**Q: A colleague mentioned a Code w/ Claude 2026 talk on Managed Agents with a customer in it. What was it supposed to cover, and which company was it?**

The company was Rakuten, and the session was "How to get to production faster with Claude Managed Agents." Anthropic billed it as having two parts. One was the fundamentals of building and deploying a production-grade agent. The other was a firsthand account of how Rakuten is using Managed Agents to power its work. Managed Agents is the offering on the Claude Platform that, by Anthropic's description, now handles secure infrastructure, state management, permissioning, and the reworking of agent loops that each model upgrade used to require.